Planning a launch-day livestream, a cooking-show app's backend developer caches the company's Claude throughput ceilings in a config file. His comment reads "small list, one request is enough," and he stores whatever the first response contains.

That assumption is unsafe. The numbers come from the rate limit reports of the Admin API, Claude Platform's organization-management API: `rate_limits` for the organization and `workspaces.rate_limits` for one workspace. Both lists have supported pagination since launch, so a single response cannot be treated as complete. They should be paged like the member or workspace lists. In the Python SDK, iterating does this, as the iterator fetches more pages:

```python
for limit in client.beta.organization.rate_limits.list(model="claude-opus-5-6"):
    print(limit)

for limit in client.beta.organization.workspaces.rate_limits.list("wrkspc_..."):
    print(limit)
```

The organization list accepts optional `model` and `group_type` filters. With curl, `GET /v1/organizations/rate_limits` returns one page per request, and the caller follows the cursor.